`SKILL.md` is the required file in a custom Skill bundle, the directory that defines an Agent Skill you upload to Claude Platform. It carries YAML frontmatter with `name` and `description`, and any supporting scripts or resources accompany it in the directory. Two locations are valid at upload time: the root of the upload, or the top of a single enclosing folder, as in `financial_skill/SKILL.md`.